**Q: Each of our Claude API calls carries a different uploaded document, and cache reads are a sliver of our input. What did we misconfigure?**

Possibly nothing. Prompt caching reprices content that repeats from one request to the next. When most of the input is a payload unique to each request, like your documents, that part can never be cached, so the read share stays low even with a correct setup.

A second harmless case comes with batch processing: misses among requests that run concurrently in a batch are artifacts of that concurrency.

Neither situation is a cache-breaker, meaning a change that invalidates a prefix that should have been reused, and neither has a fix. Rule both out first. Hunting for a breaker makes sense only when a low `cache_read_input_tokens` figure remains unexplained by them.